An infrastructure engineer sees the cloud provider refusing to start one kind of machine while every other kind provisions normally. Developers are asking what broke, and she can't find a bad change.

The example runner-infra triage reference in Anthropic's oncall-kit, whose content is fictional, calls this a stockout: capacity errors on one instance type usually mean the provider is out of that machine type. Builds are slow, not broken. The reference treats it as an "overcast" fact to communicate, "not a bug to fix," and its correlation table says to communicate it as overcast, not stormy. The check is:

```
(query: {{logs}} → provisioning errors, last 2h)
```

Here `{{logs}}` stands for the team's log store. Her job is to tell people what is happening. She proposes a fallback instance type only if policy names one.